# Tunnels and Tunnel Certificates Compared in the Tunnels API

The Claude platform's Tunnels API works with two kinds of resource: tunnels, and the tunnel certificates whose paths are nested under a tunnel. Its reference documents ten endpoints, split six to four between them. Every one of the ten is in research preview, requires the `anthropic-beta: mcp-tunnels-2026-06-22` header, and may change without a deprecation period.

Both resources have create, get, list and archive operations. Tunnels have two more, reveal token and rotate token, which accounts for the difference in count.

| Operation | Tunnels | Tunnel certificates |
|---|---|---|
| Create | Yes | Yes |
| Get | Yes | Yes |
| List | Yes | Yes |
| Archive | Yes | Yes |
| Reveal token | Yes | No |
| Rotate token | Yes | No |

The paths follow a shared pattern. Retrieving one item is a GET on its identifier, and archiving it is a POST to the same path with `/archive` added. A tunnel needs only `{tunnel_id}`, the placeholder for its identifier:

```
GET  /v1/tunnels/{tunnel_id}
POST /v1/tunnels/{tunnel_id}/archive
```

A single certificate needs two identifiers, `{tunnel_id}` and `{certificate_id}`:

```
GET  /v1/tunnels/{tunnel_id}/certificates/{certificate_id}
POST /v1/tunnels/{tunnel_id}/certificates/{certificate_id}/archive
```

Creating and listing certificates share one path under the tunnel. POST creates a tunnel certificate there, while GET lists the tunnel's certificates:

```
POST /v1/tunnels/{tunnel_id}/certificates
GET  /v1/tunnels/{tunnel_id}/certificates
```